**`attachments` in `UserPromptSubmit` hook input (Claude Code 2.1.348)**

`attachments` is a field that Claude Code 2.1.348 added to the input passed to `UserPromptSubmit` hooks. It lists the images and documents that were sent along with the prompt. Each image in the list comes with a file path. Claude Code is Anthropic's agentic coding tool for the terminal, and its changelog records this addition under version 2.1.348.